**Why Claude Code won't modify a Shift-JIS or Windows-1252 file**

A binary file, a UTF-8 file with an invalid byte sequence, and non-ASCII text stored in a legacy encoding like Shift-JIS or Windows-1252 can all be turned away when Claude tries to change them in Claude Code. The rule behind this looks at encoding: a file gets refused if it isn't valid UTF-8 and has no little-endian UTF-16 byte-order mark. The tools that enforce it are `Edit`, `Write`, and `NotebookEdit`.